**Checking how a Managed Agents thread's agent was configured on Amazon Bedrock**

To see which model, system prompt, tools, MCP servers and skills applied when a thread was created in Claude Managed Agents on Amazon Bedrock (beta), inspect the thread's agent snapshot. It lists them as `model`, `system`, `tools`, `mcp_servers` and `skills`, with `{session_id}` already filled in for the skill folders. The agent is identified by `id` and `name`, and `version` says which agent version was captured. Both `system` and `description` are null when unset. This object has `type: "agent"` and is named `BetaManagedAgentsBedrockSessionThreadAgent`.